An indie developer's virtual book-club app, built on a Zoom web SDK, never rises above 360p, whatever he changes in the video code.

The troubleshooting table in the HD video resolution guide of the partner-built Zoom plugin for Claude (anthropics/knowledge-work-plugins repository) lists two causes for video stuck at 360p. The first is a container that is too small, and the fix is to resize it to at least 1280×720. The second is missing headers for SharedArrayBuffer, the browser feature without which sending tops out at 360p. The fix there is to add the COOP and COEP headers on the server:

```
Cross-Origin-Opener-Policy: same-origin
Cross-Origin-Embedder-Policy: require-corp
```

He should measure the rendered container and inspect the server's response headers, since either problem produces the same symptom.